After adding a log line that records why Claude declined, the developer of a cocktail recipe chatbot sees the logger crash on perfectly ordinary answers.

The logger reads `stop_details` on every Claude Messages API response. That object identifies the policy category behind a refusal, and it is `null` for any other `stop_reason`. A normal answer contains:

```json
{
  "stop_reason": "end_turn",
  "stop_sequence": null,
  "stop_details": null
}
```

The fix is to look for a category only when `stop_reason` equals `refusal`.

Testing whether `stop_details` is non-null is a weaker substitute, because there is an exception. When a request enables Resumable Messages, a beta in which one turn can span several requests, every response has `stop_details`, and its `type` repeats `stop_reason`. A presence check would then count finished recipes as refusals, whereas a check on `stop_reason` stays correct.